**Finding the ID needed to resume a session**

Picking up a Claude Agent SDK conversation later requires its session ID, since each interaction either starts a session or continues one. Python developers making multiple calls can let `ClaudeSDKClient` track the IDs for them. Otherwise there are two places to read the value. At the start, the init `SystemMessage` carries it, directly in TypeScript and within its `data` in Python. At the end, both languages provide it in the `session_id` field of `ResultMessage`.